A newcomer who needs to learn what Claude Cowork is, get it set up, see what it can do and then hand it a first task will find those four topics grouped together on Claude Academy. Each topic has a lesson of its own, running from the definition through setup and capabilities to the first handoff. They make up the part named "Meet Claude Cowork", which starts the course "Introduction to Claude Cowork".